**Code review checklist item: per-turn `stop_reason` handling in a streaming tool runner. What exactly should I see?**

With `client.beta.messages.toolRunner` and `stream: true` in the Claude TypeScript SDK, expect a check on every turn, right after `finalMessage()`. The loop stops on `refusal` or `schema_enforcement_failed`. When the turn holds a tool call, it also stops on any value other than `tool_use` or `pause_turn`.

```typescript
const message = await messageStream.finalMessage();
const hasToolUse = message.content.some((b) => b.type === "tool_use");
if (message.stop_reason === "refusal") break;
if (hasToolUse && message.stop_reason === "end_turn") break;
if (hasToolUse && message.stop_reason !== "tool_use" && message.stop_reason !== "pause_turn") {
  throw new Error(`tool input cut off by ${message.stop_reason}`);
}
if ((message.stop_reason as string) === "schema_enforcement_failed") {
  throw new Error("output never matched the schema");
}
```

Any surrounding retry logic should rethrow these errors. `max_tokens` on a text-only turn passes through, and the truncated text is returned.